**Q: Last year we set `inferenceGatewayAutoModeServerChecks` to `false` so our provider wouldn't see session details. How do we switch it back, and what changes?**

Wait until your Auto mode test passes on one device, then change `inferenceGatewayAutoModeServerChecks` to `true` in every place where you set it to `false`. Users then need to quit Claude Desktop, reopen it, and start new sessions. This key controls **Server-side Auto mode checks**, which has the model provider behind your LLM gateway review Claude's actions. Since you turned it off to keep details from the provider, be aware before flipping it that the review sends session details, such as folder paths and a user name, to both your gateway and your provider.